Adjusting the thinking settings themselves between turns might seem certain to disturb earlier reasoning on the Claude API, but at present it does not count as an edit. The same holds for changes to `max_tokens`, `temperature` and other sampling parameters, `tool_choice`, `metadata`, `stop_sequences`, `stream`, `service_tier`, `output_config` with its effort setting, and `model`, although a new `model` sets off the separate model check. All of these fields, like the `thinking` configuration, are today outside the prefix that preserved thinking's prefix check compares for replayed thinking blocks.